The `/status` command in Claude Code shows how much of a Pro, Max, or Ultra plan's allocation remains.

```
/status
```

That allocation is shared. Usage limits on these plans span both Claude (the web, desktop, and mobile apps) and Claude Code, so activity in either tool counts against the same limits. Warning messages also appear as a subscriber approaches any of the limits.